Hana, an on-call site reliability engineer, gets an alert from a script claiming that a Claude model is gone because its shutdown date passed last week. The script compares today's date with `retires_at` from the Anthropic Terraform provider's `anthropic_models` data source, and that comparison does not establish retirement.

`retires_at` is an RFC 3339 datetime string for the model's currently scheduled retirement date. The schedule can be revised until retirement occurs. The value is `null` while the model is `active` or while no retirement is scheduled. On a `deprecated` model, a past date means that retirement is overdue, not that it has occurred.

The lifecycle stage is the retirement signal. Each item reports its stage in `model_lifecycle`, so Hana changes the script to treat a model as gone only when that attribute reads `retired`.